**Reusing computer use and browser use tool entries on Google Cloud**

A team that moves a computer use or browser use integration from the Claude API to Google Cloud can keep its `tools` entries as they are. Google Cloud support came on August 20, 2026, one day after the Claude API release. The models covered on those dates were Claude Opus 4.8, Claude Sonnet 5, Claude Opus 5, Claude Mythos 5, and Claude Fable 5. The toolsets in question are `browser_toolset_20260801` and `computer_toolset_20260801`.